Running stock, orders and production on live data from inside Claude, with no need to switch between apps, is the purpose of one of the listings among the Claude marketplace's plugins. The software behind it is made for product businesses and handles inventory management. Its name is Katana Cloud Inventory, and the listing presents it as a way to work in Katana from Claude.